**Walkthrough: a nightly job that syncs team notes into an agent's memory**

Each night a script mirrors a folder of notes into a memory store, the persistent memory of Claude Managed Agents (beta). Each note becomes a memory, a text document at a `path`. The script calls the HTTP API with `anthropic-beta: agent-memory-2026-07-22`.

**Survey.** The job begins with ListMemories, `GET /v1/memory_stores/{memory_store_id}/memories`, narrowed with `path_prefix` and `depth`. Results can be of two kinds, `Memory` or `MemoryPrefix`, so the loop checks which kind it has before treating an item as a document. The `view` option decides whether `content` is populated, and the job sets `view: "basic"` because it isn't reading text yet.

**Read.** For a note that needs comparing, the job calls GetMemory on `/v1/memory_stores/{memory_store_id}/memories/{memory_id}`. No `view` is passed, because this call defaults to `full`.

**Add.** New notes go through CreateMemory, a `POST` to the collection URL. If another writer filled the path after the survey, the response is `409` with `memory_path_conflict_error`. The job takes `conflicting_memory_id` from it and handles the note as an edit.

**Edit.** Changed notes go through UpdateMemory with a guard:

```json
{
  "content": "<new text>",
  "precondition": {"type": "content_sha256", "content_sha256": "<hash>"}
}
```

A hash mismatch produces `409` with `memory_precondition_failed_error`, and the job rereads the memory before trying again.

**Remove.** Notes that left the folder are deleted with DeleteMemory, `DELETE` on the memory's URL. `precondition` belongs to update alone, so the job uses this call's own optional parameter, `expected_content_sha256`.